**How to Finish a Cut-Off Response on Claude Haiku 4.5 (Python SDK)**

These steps follow the May 8, 2024 Claude Cookbook notebook on sampling past the `max_tokens` limit. They apply only to the legacy model `claude-haiku-4-5`; current Claude models answer the second request below with a 400.

1. Send the prompt and keep the response.
2. Send the identical prompt again, followed by the truncated text as a final assistant message. This is the "prefill."
3. Read the continuation from the new response.

```python
import anthropic

client = anthropic.Anthropic()
MODEL_NAME = "claude-haiku-4-5"
prompt = """
Please write five stories. Each should be at least 1000 words. Number the words to make sure you don't lose track. Make each story about a different animal.
Put them in <story_1>, <story_2>, ... tags
"""

message = client.messages.create(
    model=MODEL_NAME,
    max_tokens=4096,
    messages=[{"role": "user", "content": prompt}],
)

message2 = client.messages.create(
    model=MODEL_NAME,
    max_tokens=4096,
    messages=[
        {"role": "user", "content": prompt},
        {"role": "assistant", "content": message.content[0].text},
    ],
)
print(message2.content[0].text)
```

The text in `message2.content[0].text` is the remainder. In the notebook's run, Claude Haiku 4.5 resumed mid-sentence: the first output stopped at "causing the rest of the flock" and the second started with "to disperse in a whirlwind of vibrant colors", then completed the story.

Budget for the extra input. The prompt travels in both requests, so its input tokens are billed twice. The first response, 4096 tokens here, is billed a single additional time as input when Claude reads it back, but you do not pay for it twice as output.